**Q: We have two company email domains, plus a few contractors on Gmail. Can all of them find and join our Claude organization?**

Both company domains can be allowed, but Gmail can't. Organization discovery on Claude Team and Enterprise plans lets people find and join an organization based on their email domain. The organization owner's domain appears on the Domains list automatically. For your second domain, an admin clicks "+ Add domain" under Domains on the Organization and access page, verifies the domain, and toggles Discoverable on.

Personal email domains (like Gmail) and .edu domains can't be added to the allowed list, so your contractors' Gmail addresses can't be covered this way. Discovery also isn't available if your organization has single sign-on (SSO) enabled.